**Tenant administrators in Claude for Government**

Tenant administrators are a named list of people, kept on the Admins page of the Claude for Government tenant admin portal. They are the only people who can open that portal. The list stands apart from the roles inside organizations, so holding a role in an organization, such as being one of its owners, does not by itself put someone on it.